**Which fixed cleanup timers does the EFS S3 bucket ship with, apart from transcripts and review files?**

The Enterprise Frontier Safeguards (EFS) CloudFormation template sets these lifecycle rules:

- Noncurrent object versions under `slab/`, `media/`, `safeguards-data/slab/` and `safeguards-data/media/` expire after 3 days.
- Inventory reports under `inventory/` and `safeguards-data/inventory/` expire after 14 days.
- Incomplete multipart uploads are aborted 7 days after they start.
- Expired delete markers are removed.

Treat the list as fixed. If the bucket lacks one of the required rules, or gains an extra expiry rule, it fails "Test setup" or a later check.